An agency's platform lead, Dana, switches a client project's paused Claude API key back on and wants her log to record who made the key and which workspace it belongs to.

The response of the Enable API Key endpoint (`POST /v1/organizations/api_keys/{api_key_id}/enable`, in the Claude API's beta organization API) carries that information. Its example response includes these fields:

```json
{
  "created_by": {
    "id": "user_01WxYzAbCdEfGhJkMnPqRsTu",
    "type": "user"
  },
  "key_type": "user",
  "principal": {
    "type": "user_actor",
    "user_id": "user_01WxYzAbCdEfGhJkMnPqRsTu"
  },
  "scope": {
    "type": "workspace",
    "workspace_id": "wrkspc_01AbCdEfGhJkLmNpQrStUvWx"
  }
}
```

For a key shaped like this one, Dana reads the creator from `created_by.id` and the workspace from `scope.workspace_id`. `key_type` is the plain string `"user"`, while `principal` is an object with the type `"user_actor"` and a `user_id`. The endpoint re-enables disabled keys, though not archived, expired or Admin API keys.